**Q: I ran `go install` for the Claude Platform CLI and it finished with no errors, but my shell says `ant` isn't found. Did the install silently fail? I'm new to Go and have no idea where the thing went.**

The likely cause is that your shell doesn't look in Go's bin directory. `go install` places the `ant` binary in `$HOME/go/bin` by default, or in `$GOPATH/bin` if you have set GOPATH. To see the base directory on your machine, run:

```sh
go env GOPATH
```

Then add the Go bin directory to your PATH by putting this line in your shell profile, such as `.zshrc` or `.bashrc`:

```sh
export PATH="$PATH:$(go env GOPATH)/bin"
```

With that directory on your PATH, the shell can find `ant`.